# Porting the Security posture read loop to Python

This function reads Security posture activities from the Claude Compliance API Activity Feed over plain HTTP with the `requests` library, for delivery to a security information and event management (SIEM) system. It needs a Compliance Access Key that covers the organization and has the `read:compliance_activities` or `read:org_audit` scope.

```python
import os
from datetime import datetime, timedelta, timezone
import requests

URL = "https://api.anthropic.com/v1/compliance/activities"
HEADERS = {
    "x-api-key": os.environ["ANTHROPIC_COMPLIANCE_ACCESS_KEY"],
    "anthropic-version": "2026-10-21",
}

def run(stored_ids, store):
    since = datetime.now(timezone.utc) - timedelta(hours=4)
    query = {
        "activity_types[]": "org_security_control_attestation_updated",
        "created_at.gte": since.strftime("%Y-%m-%dT%H:%M:%SZ"),
        "order": "asc",
        "limit": 5000,
    }
    cursor = None
    while True:
        params = dict(query)
        if cursor is not None:
            params["after_id"] = cursor
        response = requests.get(URL, headers=HEADERS, params=params)
        response.raise_for_status()
        page = response.json()
        for activity in page["data"]:
            if activity["id"] not in stored_ids:
                store(activity)
                stored_ids.add(activity["id"])
        if not page["has_more"]:
            break
        cursor = page["last_id"]
```

Four parameters make up the query. The `activity_types[]` filter selects only these activities, `created_at.gte` sets the earliest `created_at` to read, `order=asc` returns the oldest first, and `limit` is 5000. Passing them through `params` URL-encodes them.

The cursor lives only inside one call. It starts as `None`, takes the value of `last_id` after each page that has more behind it, and travels as `after_id`.

`stored_ids`, by contrast, has to outlast the call. Schedule `run` as often as your alerts need, for example every 5 minutes; each call covers most of the same 4 hours as the one before it, so the check on `id` is required. You supply `store` and the persistence of `stored_ids`. Retries are left out of this listing and belong around the `requests.get` call.